**Q: I'm new to this. Our test suite fails randomly sometimes and passes on a rerun. Does the tech-debt skill in the Engineering plugin treat that as debt at all?**

It does. Tests that fail intermittently are called flaky tests, and the tech-debt skill names them as an example of test debt. The category has two more examples: low coverage and missing integration tests. The risk that the skill gives for test debt is that regressions ship, meaning changes that break previously working behavior get released. Test debt is one of six categories of technical debt in this skill, which Anthropic includes in the Engineering plugin in its anthropics/knowledge-work-plugins repository on GitHub.